**Q: The Monta plugin for Claude has two commands with nearly the same name. Am I right that the singular one is for a single charger and the plural one is a list?**

That's correct. In the Monta plugin, which operates EV charging infrastructure through the Monta API, `/charge-point` gives a deep dive on one Monta charge point. It covers that charge point's status, connectors, recent charges, statistics and logs.

`/charge-points`, with the final s, lists Monta charge points with their current state. The list can optionally be filtered by site, by team or by state. Use the plural command for an overview and the singular command for detail on one charge point.